**"Can move without some files" in Claude Design move results**

"Can move without some files" is the part of the results that lists projects held back when several standalone Claude Design projects move to Claude together. They have files in the way, so they stay in the standalone version while the rest move. To keep the files, open each project there and fix them first. Otherwise, check which projects are selected and click "Move without those files." Once the results are closed, a notice with a button such as "Review 3 projects" shows on Claude's Artifacts page and the standalone home page.